`{"multiagent": {"type": "multiagent_20261001"}}` is the smallest multiagent configuration for an agent in Claude Managed Agents (beta). With nothing else specified, `subagents` and `workflows` are both enabled. Each of those two settings also has `inline_agents` enabled, which governs agents that the agent or a workflow defines itself. The type is unavailable on Amazon Bedrock, where the block takes only `coordinator`.